Say an application on the Claude API asks Claude to write and run a short script that computes statistics, and the team has no wish to maintain an isolated environment for it. What they need is a sandbox that someone else operates. Anthropic hosts such a container, complete with built-in sub-tools for files and for bash, and offers it as the server-side code execution tool.